During a vendor review, a security director puts two standard questions to any supplier: who was this tool designed for, and does the company that makes it rely on it too?

For Claude Security, Anthropic's product that scans code with Claude Mythos 5.1 and suggests patches, one line answers both. Anthropic describes it as "Built for security teams, used by Anthropic." Security teams are the intended users, and Anthropic says that it uses the product itself.

Under that description Anthropic lists what such teams get: details about every finding, suggested fixes that maintain the code's structure and style, webhooks to Slack or Jira, export for audit, scheduled recurring scans, and human review and approval of every patch. The director can record the statement about internal use as Anthropic's own claim.